**How do I see which workspaces a telemetry destination covers, and change that one workspace at a time?**

In the Claude beta API, a telemetry destination is an OpenTelemetry destination registered for your organization, and it has a workspace list. Reading that list returns the newest entry first. Adding and removing work on a single workspace per call, named in the path: `POST` puts it on the list and `DELETE` takes it off.

```
GET    /v1/organizations/telemetry_destinations/{destination_id}/workspaces
POST   /v1/organizations/telemetry_destinations/{destination_id}/workspaces/{workspace_id}
DELETE /v1/organizations/telemetry_destinations/{destination_id}/workspaces/{workspace_id}
```

The add and remove calls share one path, so only the HTTP method tells them apart.